**`memory_store` resources: how each environment type delivers them**

A `memory_store` resource in Claude Managed Agents (beta) appears in the sandbox as a directory. In a `cloud` environment, Anthropic mounts it at `/mnt/memory/<name>/` as a live FUSE mount. In a `self_hosted` environment, the SDK's `EnvironmentWorker` (Python, TypeScript or Go) downloads each store to `/mnt/memory/<store-name>/` and syncs it on an interval. The `ant` CLI worker does not mount memory stores, and the C#, Java, PHP, Ruby and Rust SDKs lack this support.